For a recipe app, a developer is building a settings screen with a "skip the reasoning, just answer" switch. He has been finding out which models honor it by trying them and noting the failures.

Claude Platform has a defined set of models that support turning off thinking, the step where Claude reasons before responding. These model IDs can fill his allowlist:

- `claude-opus-5`
- `claude-opus-4-8`
- `claude-opus-4-7`
- `claude-opus-4-6`
- `claude-opus-4-5-20251101`
- `claude-sonnet-5-5`
- `claude-sonnet-5`
- `claude-sonnet-4-6`
- `claude-haiku-5-5`
- `claude-haiku-4-5-20251001`

The switch should appear only for these ten. It also needs model-specific handling: Claude Sonnet 5.5 takes the thinking type `between_tools`, whereas Claude Opus 5 and Claude Haiku 5.5 take `disabled`, and those three require `high` effort or lower.